The Usage page (`platform.claude.com/spending/api-usage`) and the Cost page (`platform.claude.com/spending/cost`) in Claude Console show data similar to what the legacy Usage and Cost API returns. The API delivers an organization's historical API usage and cost programmatically and in granular form. That lets a Claude Console organization run deeper analysis than the Console itself makes available.